An LLM embedding, the multi-dimensional score that a large language model such as Claude gives each token, has thousands of dimensions rather than two or three. The exact number varies by model. A size of 4,096 is common in open-weight models, and at that size the word "cat" would be a list of 4,096 numbers, along the lines of `[ 0.031, -0.184, 0.772, …, -0.094 ]`.